A developer who joined a company last month keeps running into choices made before his time, such as why the team picked its database. He would like to ask Claude and wonders what kind of question leads to a lookup in the company's own material.

The Stack Internal plugin, made by Stack Exchange, Inc. and listed in the Claude marketplace, includes a component named "search". Its description states when it applies: "Search Stack Internal when the user asks about their organization's knowledge, policies, technical decisions, or documentation, or explicitly asks to look something up in Stack Internal."

The description gives two routes. One is the topic, and his database question concerns a technical decision of his organization, which is among the four subjects named. The other is a direct request, so he could also ask explicitly to look the matter up in Stack Internal.